To give the prioritization of Model Context Protocol (MCP) specification work an evidence base, enterprise pain points and failures seen in production are written up, and those failure scenarios are anonymized. The write-ups take the form of problem statements and use cases, and the community group that produces them is the MCP Enterprise Interest Group, known in short as the Enterprise IG.